# Troubleshooting: portal forms and local files in Cowork

**Situation:** You asked Claude in Cowork, a workspace in the Claude Desktop app, to fill vendor intake forms in a procurement portal using details from your files, and the task is not going as expected.

**Expected behavior:** With the Claude in Chrome connector, Claude opens the portal in a new browser tab and fills out the intake forms directly while it reads vendor details from your chosen folder.

## Check the connector
Browser work in Cowork goes through Claude in Chrome, and three things should be done before the task starts. Claude in Chrome has to be installed, its connector has to be enabled under Settings > Connectors, and it has to be selected from the Connectors menu in the Cowork session.

## Check your login
Claude operates inside your authenticated browser session. Sign in to the procurement portal first, then start the task.

## Check that Claude Desktop is open
When a task starts from Claude Desktop, local files are reached through the app while it is open. You don't have to paste vendor details into the conversation. The files Claude uses are processed on Anthropic's servers.

## The form is filled but not submitted
This matches Claude Academy's vendor onboarding example, where Claude completes the intake form in the Chrome tab and reports that it is ready for the user to review and submit.

## Something looks off mid-task
Look at the progress panel, which displays the files Claude is reading and its action at each step. You can steer the work while it is still running.